Two preparations belong ahead of a move to any model later than Claude 5.5 if the app uses structured outputs or strict tool calls: update the SDK, and add handling for one more stop reason (the value that says why a Claude API response ended). On those models, the output can in rare cases fail to match the schema the developer supplied. As announced on December 21, 2026, the response then stops with `schema_enforcement_failed`.